An on-call engineer for a ski resort conditions bot is puzzled. When the bot used to read too many lift-status pages, the logs showed a tidy error code. Since an upgrade, some overruns appear as failed code runs instead.

Both symptoms come from `max_uses`, the parameter that limits how many fetches Claude's web fetch tool makes in one turn on the Messages API. The report depends on where the extra call came from. If Claude calls web fetch directly more times than allowed, the `web_fetch_tool_result` is an error with the code `max_uses_exceeded`. If the surplus calls come from code execution, the code execution run ends with an error.

The upgrade explains the change: `web_fetch_20260209` and later versions support dynamic filtering, where Claude writes and runs code on the code execution tool. The bot's alerting should watch for both outcomes.